**An empty report file**

Hannah's nightly job checks her team's plugins and saves a machine-readable report for each. One morning a report file is empty, and the next step crashes while parsing it.

Her job runs Claude Code's `claude plugin validate` with `--json`, a flag that requires Claude Code v2.1.259 or later. The empty file points to exit code `2`. That code means the validator itself failed, for example on an unreadable path. Its verdict line is `Unexpected error during validation: <reason>`. An error found in the plugin exits `1` instead.

On exit `2` with `--json`, the command writes nothing to stdout, and the error message goes to stderr. Hannah captures both streams and tests the code before parsing:

```bash
claude plugin validate ./my-plugin --json > report.json 2> error.log
if [ $? -eq 2 ]; then cat error.log; fi
```